`comment-analyzer` is the agent in Anthropic's PR Review Toolkit plugin that focuses on the accuracy and maintainability of code comments. It analyzes four things: whether comments match the actual code, how complete the documentation is, comment rot and technical debt, and comments that are misleading or outdated. The plugin's README recommends it after adding documentation, before finalizing pull requests that change comments, and when reviewing comments already in the code. A sample trigger is "Check if the comments are accurate".